**We have an eval now. Can I ship all my Claude API cost changes together?**

*I've got caching, batching and an effort change lined up, and one eval run would be quicker.*

Apply them separately. Once a project has an eval, a test of its output quality, the Claude API cost levers become a hillclimb, a loop with three moves:

1. Make one change.
2. Test it against the eval.
3. Keep the change or revert it.

Then repeat with the next lever. Bundling your three changes would leave you unable to tell which one moved the result. Take caching and batching first, since they don't reduce output quality, and try the effort change afterward because effort trades intelligence for cost.